**Troubleshooting sessions that stay queued with on-demand runners**

Sessions that remain queued in a Claude Code self-hosted environment (public beta, Team and Enterprise) call for two checks, in order. Start with the queue counts, which the on-demand runner orchestrator returns in its `/healthz` body. Then look for the reason a spawn failed by expanding the failed session on the **Cloud environments** admin page (https://claude.ai/admin-settings/cloud-environments), under the environment's **Activity** tab. To have that session's runner requested again, choose **Retry**.